**Design note: rate-limit budgets for a service built on Claude Managed Agents**

Our service creates agents and sessions, manages environments, and uploads files through the Claude API. These calls fall under several different limits, so the scheduler tracks them separately.

**Request limits.** Managed Agents (beta) endpoints are capped in requests per minute (RPM), counted per organization. Since the scope is the organization, all of our workers draw on the same allowance.

- For Agents, Sessions and Vaults, create operations are allowed 300 RPM.
- For the same three resources, every other operation is allowed 600 RPM.
- For Environments, all operations are held to 60 RPM, and at most 5 requests may be in flight concurrently.

Environments are the tightest group and the only one of the three with a listed concurrency cap. The scheduler therefore gives environment calls their own queue, which never has more than 5 requests open and stays within 60 per minute.

**Token limits.** The RPM caps are separate from the Messages API token limits, but sessions are not exempt from the latter. When a model runs inference inside a session, it consumes the organization's standard ITPM and OTPM allowance (input and output tokens per minute). Staying under the request caps says nothing about token headroom, so capacity planning for busy sessions needs both numbers.

**Files and Skills.** Calls to the Files API and Skills API are not governed by the Managed Agents RPM figures. They follow the standard tier-based rate limits and get a separate budget in the scheduler.